**Q: Which of my client's requests will fail while an agent is paused, and which still go through? We host Claude Managed Agents ourselves.**

On a self-hosted server, three kinds of request for the paused agent are rejected: new sessions, messages, and tool confirmations. Each gets a `400` error, and you can recognize it by `error.details.error_code`, which is `agent_paused`.

The refusal extends to coordinators. If a coordinator lists the paused agent as a subagent, a new session of that coordinator fails with the same error, even though nobody paused the coordinator.

Tool results are the exception. The server keeps accepting them during the pause, unless the same request also contains an interrupt.